**Q: We install Claude Code on our SSH build hosts ourselves. What did we need on them for Claude Desktop 18.57950.2? A new helper as well?**

You needed only a new Claude Code version. Claude Desktop v18.57950.2 (2026-12-09) bundled Claude Code 2.1.341 and required that same version on SSH hosts. The SSH helper was unchanged at b64ef881a84fdc08c3d2de36e2d39269e388a0bd.

Timing mattered for administrators who install Claude Code on SSH hosts themselves or serve it from their own mirror. They had to add 2.1.341 before people's computers updated, or Code sessions on those hosts might not start. Later releases raised the requirement again: v19.9903.1 (2026-12-10) needed 2.1.345, and v20.24353.0 (2027-01-05) needed 2.1.359.